**MacOS-MCP: Connecting AI Agents to the Mac Desktop**

MacOS-MCP is a lightweight, open-source MCP (Model Context Protocol) server listed in the Claude marketplace. Its tagline calls it a "Lightweight MCP Server for macOS desktop interaction," and its purpose is to act as a bridge between AI agents and the macOS operating system.

An agent built on a large language model (LLM) can use MacOS-MCP to carry out real-world tasks on a Mac. The listing names six examples: launching apps, managing windows, interacting with the user interface (UI), automating a browser, capturing the state of the desktop, and executing shell commands. The server performs this work with the native accessibility and automation APIs of macOS.

Two system interfaces are named under the feature heading "Native macOS Integration." They are the macOS Accessibility API and the Quartz event system, and MacOS-MCP goes through them to interact with applications, windows and UI elements.

The server is not tied to one model. Its listing describes the approach as "Bring Your Own LLM/VLM," where VLM stands for vision-language model, and states that MacOS-MCP works with any language model. Visual snapshots are an optional addition that the server provides when they are needed.

Taken together, these features divide the work in two. The user supplies the language model that drives the agent, and MacOS-MCP supplies the connection to macOS through which that agent reaches apps, windows, the browser and the shell.